A maintenance planner learns weeks later that a bearing failed from misalignment. The technician fixed it, but her service schedule never changed, and the same failure could return.

The breakdown-diagnosis skill in Anthropic's Claude for Manufacturing plugin says this loop almost never gets closed today, because the person diagnosing is not the person who owns the PM (preventive maintenance) schedule. Once a diagnosis lands, it drafts for the planner a specific interval or procedure change for that asset and that failure mode. Its example is a bearing that failed from misalignment at 1,400 hours, where the interval or the procedure should probably change. Without the current PM plan, the step stays but becomes a recommendation that first asks what today's interval is. The skill treats this as the reactive-to-proactive step and as core behaviour, not an extra.